**Q: Aren't "training data cutoff" and "reliable knowledge cutoff" just two names for one thing?**

They measure different things for a Claude model. The reliable knowledge cutoff is the date through which the model's knowledge is most extensive and reliable. The training data cutoff describes the broader range of data used. The confusion is understandable because the two dates coincide on the latest models: Claude Opus 5.6 and Claude Sonnet 5.6 show October 2026 for both, while Claude Fable 5.2 and Claude Haiku 5.5 show June 2026 for both. Anthropic's Transparency Hub (https://www.anthropic.com/transparency) has the details behind each cutoff.